**Web search tool, web fetch tool: what each returns**

The web search tool (`web_search`) looks across the web for information beyond Claude's knowledge cutoff and supplies cited sources. The web fetch tool (`web_fetch`) retrieves the full content of webpages and PDF documents that are specified. Anthropic runs both as server tools in the Claude API, so your application writes no handler for them. Results come to you directly, except when Claude calls one in the same group of parallel tool calls as a client tool that your application runs.